**MCP server removal from a session in Managed Agents 0.20.0**

MCP server removal from a session takes two changes in self-hosted Claude Managed Agents 0.20.0: remove the MCP server, and remove its toolset. Both changes must be part of the same update. Otherwise the update returns a `400` error, and the agent keeps its access to that server. Review any client code written for 0.18.0 that removes MCP servers from sessions, because this is one of the requests that can fail after the upgrade.